**Who can make a marketplace's plugins update by themselves**

Three parties can cause a marketplace's plugins to update automatically in Code sessions of Claude Desktop on third-party (3P): the user, Claude Code's managed settings, and the settings of a repository that the user trusts. Each does so by turning on the marketplace's auto-update. Some marketplaces need no such step, since auto-update starts on for Anthropic's list of plugins, for most Anthropic marketplaces and, from version 20.24353.0, for managed-settings marketplaces that aren't pinned to a full commit SHA. All remaining marketplaces start with it off.